A fresh laptop arrives for the platform engineer at a tile importer, who will use it to deploy the software that connects claude.ai to the company's internal quoting server. She wants an install list.

For a Claude Enterprise MCP tunnel on Kubernetes, the list is `kubectl`, Helm 3.19 or later, cosign 3 or later, and OpenSSL 3. The setup commands run in bash or zsh.

The tunnel stack can reach the cluster by any of four methods: Helm, Argo CD, `kubectl apply`, or Kustomize. Choosing `kubectl apply` or Kustomize brings a condition, as both need the **Your own server certificate** option for the proxy. If the importer had a Linux host in place of a cluster, it would set up the tunnel with Docker Compose.